The statistical-analysis skill in Anthropic's Data Analyst plugin gives three outlier-detection methods. The z-score method is for normally distributed data, the interquartile range (IQR) method is robust to non-normal distributions, and the percentile method is the simplest. The code below shows them in that order.

```python
z_scores = (df['value'] - df['value'].mean()) / df['value'].std()
outliers = df[abs(z_scores) > 3]  # More than 3 standard deviations
```

```python
Q1 = df['value'].quantile(0.25)
Q3 = df['value'].quantile(0.75)
IQR = Q3 - Q1
lower_bound = Q1 - 1.5 * IQR
upper_bound = Q3 + 1.5 * IQR
outliers = df[(df['value'] < lower_bound) | (df['value'] > upper_bound)]
```

```python
outliers = df[(df['value'] < df['value'].quantile(0.01)) |
              (df['value'] > df['value'].quantile(0.99))]
```